**`?`, `Esc` and `Ctrl+C` in the MCP Inspector TUI**

`?` shows or hides the keybinding help in the MCP Inspector TUI, the Inspector's terminal interface. It is available whenever no dialog is open, and the reference that it displays is the full one, including the keys that are specific to the active tab.

`Esc` and `Ctrl+C` both exit the TUI. They differ when a dialog is on screen: `Esc` closes the open dialog first instead of quitting the program.